A developer whose agent resembles Anthropic's short triage job, 20 issues on Claude Sonnet 5 at $0.42 USD a run with prompt caching, image resizing and tool search on, has three measured results to weigh. One added lever never acted, because every search result stayed within 2,000 characters; that was the prune. A second fired a single time late in each run and saved 7%, which counts as no change because it is below 10%; that was compaction. The third raised cost by 73%, and it was context editing. None of these context lifecycle levers paid off on that job.